The plan at a film-script breakdown startup was for one engineer to run a command in the morning, paste the output into the team channel, and let the CTO finish in a browser after a long flight. The startup is applying to be an Enterprise Frontier Safeguards (EFS) platform on Amazon Bedrock, which lets it offer studios customer-controlled storage for retained prompts and responses.

The command is:

```bash
aws bedrock start-trusted-access-program-account-application \
  --program-identifier anthropic-efs-platform \
  --region us-east-1
```

Its response contains an `applicationToken`, which completes the link to the Verification Portal:

```text
https://portal.anthropic.com/partner-login/aws#applicationToken=<application token>
```

The plan fails on two counts. The link must be opened within an hour, and it must be treated as a secret, so a shared channel is the wrong place for it. The engineer should run the command when the person who will sign in is ready.